Compaction with preserved thinking lets thinking blocks remain valid in turns kept after a summary that the API wrote. On the Claude API it's a beta available through the Messages API on nine models. They are Claude Fable 5.2, Claude Mythos 5.2, Claude Fable 5.1, Claude Mythos 5.1, Claude Opus 5.6, Claude Opus 5.5, Claude Sonnet 5.6, Claude Sonnet 5.5, and Claude Haiku 5.5.